Adspirer Search Ads, the Claude plugin from Adspirer for Google Ads and Microsoft Advertising search campaigns, is not limited to the ad platforms. It can also read three further services: Google Analytics 4, Search Console and Tag Manager. This reading depends on a condition, which is that the user has connected those services.